Amara, a platform engineer at an online furniture retailer, is preparing a managed settings file for analysts who script with an Anthropic API key. Their machines should also follow the company's Enterprise Admin Console, and she isn't sure which ID to paste in.

The setting she needs is `allowedAdminConsoleOrgUUIDs`, which requires Claude Code 2.1.336 or later. The order of work is:

1. Turn on sign-in from Claude Code.
2. Open **Organization settings > Organization and access**.
3. Copy the **Organization ID**, not the **Parent organization ID**.
4. Add it to the computer's managed settings as an array.

```json
{
  "allowedAdminConsoleOrgUUIDs": ["xxxxxxxx-xxxx-xxxx-xxxx-xxxxxxxxxxxx"]
}
```

The value is an array even with one ID. Amara then removes `forceLoginOrgUUID` and `forceLoginMethod` from the same settings. If the machines also run Claude Desktop on the company's provider, she sets `parentSettingsBehavior` to `"merge"`.